**Recording both sides of an exchange before the compaction check**

A Python chat application that summarizes its own Claude history first puts the latest exchange, question and answer, into the list that may be summarized. The user's input goes in with role `user`, the Claude API call receives the full list, and the reply's content blocks go in with role `assistant`. Only then does the code look at token usage. This is the per-turn order of the Claude Cookbook's manual chat-loop compaction pattern (November 2025), with `client` as an Anthropic SDK client and `MODEL` as the chosen model:

```python
messages = []
for user_input in demo_messages:  # a list of user questions
    messages.append({"role": "user", "content": user_input})
    response = client.messages.create(model=MODEL, max_tokens=2048, messages=messages)
    messages.append({"role": "assistant", "content": response.content})
    # token check and possible compaction follow here
```